An airline caterer writes menu descriptions with Claude Platform on AWS. Its developer copied every address range that Anthropic publishes into the firewall, yet the API requests are still blocked on the way out.

Anthropic's IP lists apply only in part on this platform. API requests don't go to Anthropic's inbound addresses, the ones used to reach the Claude API directly. They go to the cloud provider's endpoint:

```text
aws-external-anthropic.{region}.api.aws
```

Here `{region}` is the workspace's AWS region. The endpoint resolves to AWS IP address ranges, so the caterer's outgoing rules have to permit those.

Traffic toward the caterer's own systems has gaps as well. On Claude Platform on AWS, OpenTelemetry trace deliveries come from addresses other than Anthropic's fixed outbound ranges, `160.79.104.0/21` and `153.61.208.0/20`, and some calls come from unlisted addresses. In both cases the addresses can change.